**Q: Switched my app to Claude Opus 5.5 and tool calls now fail with a 400. Nothing else changed. Why?**

Check the `tool_choice` setting, the parameter that governs how the model selects tools. On Claude Opus 5.5, two of its types, `any` and `tool`, return a 400 error. If your requests use either one, that explains the failures after the model switch. Anthropic's recommended replacement is to use `tool_choice` type `auto` together with strict tool use. Search your code for requests that set `any` or `tool`, change them to `auto`, and adopt strict tool use before sending traffic to Opus 5.5.